The `allowed_hosts` list (`allowedHosts` in Java and PHP, `AllowedHosts` in C# and Go) names the hosts that sandbox code can reach in a `limited` Claude Managed Agents (beta) cloud environment. It does not determine access to attached resources. Whatever the list contains, the agent keeps its access to three kinds of attachment: files, memory stores, and GitHub repositories. Shortening the list therefore does not cut the agent off from them.